An engineering manager at a travel startup is deciding whether to add the Alpic listing from the Claude marketplace for his group, whose MCP servers and MCP Apps run on Alpic.ai. Before saying yes, he wants an exact inventory of what it would give Claude to call.

The listing names five tools:

```
deployment-logs
get-analytics
list-projects
list-teams
show-analytics
```

Two of the five, `get-analytics` and `show-analytics`, carry analytics in their names. Another two are listing tools, `list-projects` and `list-teams`. The remaining one is `deployment-logs`. He can compare this set with the purposes that the Alpic listing states, which are managing projects, debugging deployments, and checking analytics for any MCP server and MCP App hosted with Alpic.ai.